**`activeSessions`: tracking Zoom RTMS streams**

`activeSessions` is a JavaScript `Map` in the example that the Zoom Plugin for Claude's RTMS troubleshooting guide gives for preventing multiple connections to the same Zoom RTMS stream. Its keys are `payload.rtms_stream_id` values. On an RTMS started event, a stream ID already in the map is ignored as a duplicate; otherwise the ID is added and the app connects. On an RTMS stopped event, the ID is deleted.

```javascript
const activeSessions = new Map();

function handleRTMSStarted(payload) {
  const streamId = payload.rtms_stream_id;
  
  if (activeSessions.has(streamId)) {
    console.log('Already connected, ignoring duplicate');
    return;
  }
  
  activeSessions.set(streamId, Date.now());
  connectToRTMS(payload);
}

function handleRTMSStopped(payload) {
  activeSessions.delete(payload.rtms_stream_id);
}
```